`BetaOrganizationWebhookEndpointSigningSecret` is the object that the Claude API returns with status 200 after an organization webhook endpoint's signing secret is regenerated through the beta `regenerate_signing_secret` call. It has a single field, the string `signing_secret`, which holds the new secret. Webhook deliveries are signed with that value from then on, and no other response returns it.

```json
{
  "signing_secret": "signing_secret"
}
```